**Comparing the analysis datasets in Section 9.3**

A clinical trial may analyze more than one group of its participants. Section 9.3, Populations for Analyses, of the protocol template FDA-Clinical-Protocol-Template.md (an asset of the clinical-trial-protocol skill in Anthropic's anthropics/healthcare repository) tells investigators to clearly identify and describe these analysis datasets, including which participants belong to each. The template offers the list below as a guide; a protocol may include any or all of them and is not limited to them.

| Dataset | Definition | Template's example |
|---|---|---|
| Intention-to-Treat (ITT) | All randomized participants | None given |
| Modified Intention-to-Treat | Described by example only | Participants who took at least one dose of study intervention and/or have some particular amount of follow-up outcome data |
| Safety | The subset of participants for whom safety analyses will be conducted | Participants who took at least one dose of study intervention |
| Per-Protocol | A subset of the full analysis (ITT) set who complied with the protocol sufficiently that their data would likely represent the effects of study intervention according to the underlying scientific model | Participants who took at least 80% of study intervention for 80% of the days within the maintenance period |
| Other datasets | Datasets that may be used for sensitivity analyses | None given |

The ITT definition is stated outright, while the dose, follow-up and compliance criteria for the other datasets are examples. The at-least-one-dose criterion appears twice, once for Modified Intention-to-Treat and once for Safety, although the modified ITT example may also rest on follow-up outcome data. Per-Protocol is the dataset defined by compliance, and it is drawn from within the ITT set.